**Q: In the progressive masking sample from the Zoom plugin's Form Completion Assistant use case, both tiers get passed to the Cobrowse SDK, right?**

No. The sample defines selectors for both tiers but hands only Tier 1 to the Zoom Cobrowse SDK:

```javascript
const tier1Fields = ".pii-mask, [data-privacy='full']";
const tier2Fields = "[data-privacy='optional']";

const settings = {
  piiMask: {
    maskType: "custom_input",
    maskCssSelectors: tier1Fields,
  }
};
```

Tier 1 means fields that are never visible to the support agent, matched by `.pii-mask, [data-privacy='full']`. Tier 2 means fields described as masked by default and unmaskable with consent, matched by `[data-privacy='optional']`. In this snippet `maskCssSelectors` receives `tier1Fields` alone, and `tier2Fields` is declared without appearing in `settings`. The use case is part of the partner-built Zoom plugin in Anthropic's knowledge-work-plugins repository.